Who set an agent-owned session in motion? The owner fields of a remote session in the Claude Enterprise Compliance API do not say, since `user` is `null` and `agent_id` points to the agent. A separate field names the human initiator, but only if one was recorded, which is not guaranteed for Claude Tag sessions. Sessions that a user owns always leave it `null`. That field is `started_by_user`.